Staffing, training and qualifications make up financial reporting competence, while close procedures and GAAP compliance reviews make up the period-end financial reporting process. Both groupings come from SOX 404 guidance in the finance plugin that Anthropic publishes in its `knowledge-work-plugins` repository. The plugin's `audit-support` skill lists the two as examples of entity-level controls, its name for the broad type of control that works organization-wide and affects more than one process.